**Q: Which slash commands come with Anthropic's engineering plugin? I only know about one for standups.**

There are six. The engineering plugin in Anthropic's anthropics/knowledge-work-plugins repository provides `/standup`, `/review`, `/debug`, `/architecture`, `/incident` and `/deploy-checklist`. A slash command in this plugin is an explicit workflow, meaning that the user starts it by typing its name. In order, the six generate a standup update, review code changes, run a debugging session, create or evaluate an architecture decision, run an incident response workflow and produce a pre-deployment checklist. They differ from the plugin's skills, which Claude applies automatically when they are relevant.